**Detaching without losing `acceptEdits` or `auto`**

Suppose you switch a Claude Code conversation to `acceptEdits`, then want it to continue while you work elsewhere. The mode is not reset when you detach, and the same is true of a session you moved to `auto`. Whatever permission mode the conversation had is carried into the background. This holds for the two ways of backgrounding a session you are already in, the `/bg` command and the `←` key. Agent view, a research preview, then lists the session.